A team that keeps a checklist or a style guide can point Claude at the document and have Claude cross-reference it. Later edits to the checklist are covered too: staying current with the updated version is the default behavior. Teams working in a channel of a workspace such as Slack get this from Claude Tag, on Team and Enterprise accounts.